Marco runs a translation agency and built a skill with pages of careful rules for formatting subtitle files. On line forty of the instructions he explains exactly which jobs call for it. His agent never picks it up, and the one-line summary at the top just says "Subtitle helper."

The explanation is in a place the agent hasn't read yet. With Agent Skills, an agent starts out seeing only each skill's `name` and `description`, and it opens the full `SKILL.md` after a task matches. Triggering therefore rests wholly on the description. When that text fails to convey the situations in which the skill is useful, the agent has no way of knowing to reach for it. Marco should move the "when to use this" information out of the body and into the `description` field of the frontmatter.